**Finishing a long report that stopped mid-sentence**

Suppose Claude was drafting a report and the output broke off. Sending the fragment back as a prefilled last assistant turn fails with a 400 error on Claude 4.6 and later models and on Claude Mythos Preview. The working approach shows Claude where it stopped, from the user side of the conversation, with the final text of the fragment substituted for the placeholder:

```text
Your previous response was interrupted and ended with `[previous_response]`. Continue from where you left off.
```

Moving the continuation into the user message is the standard migration for continuation prefills.